# An auction catalogue with material scattered across systems

An auction house drafts lot descriptions with Claude from a Rust service. Photos of some lots sit on the public website, others arrive base64-encoded from the photographers' upload tool, and condition reports were already uploaded to Claude Platform as files. The developer fears writing a converter for each case.

The Anthropic Rust SDK, now in beta, creates images and documents from four sources: bytes, a URL, base64 data or an uploaded file. Each item can be sent from the form it already has:

```rust
let question = MessageParam::user([
    ImageBlockParam::from_url("https://example.com/photo.jpg").into(),
    ImageBlockParam::from_base64("iVBORw0KGgo=", Base64ImageSourceMediaType::Png).into(),
    DocumentBlockParam::from_file_id("file_abc123").into(),
    ContentBlockParam::text("Draft a description of this lot."),
]);
```

`from_url` takes the address alone, `from_base64` takes the data and a media type, and `from_file_id` takes the uploaded file's ID. Raw bytes go through `ImageBlockParam::from_bytes`, also with a media type.